# Decision guide: which `anthropic_rbac_role` attribute answers which question

In the Anthropic Terraform provider, which is in public beta, the `anthropic_rbac_role` data source reads one RBAC (role-based access control) Role. The questions below point to the read-only attribute that applies in each case.

**Is the role built-in or custom?** Consult `source`. It carries this information in two nested attributes, `source.built_in` and `source.custom`.

**Can the organization's administrators change or delete the role?** That depends on its kind. According to the schema, a built-in RBAC Role is provisioned by Anthropic, and administrators can neither change it nor delete it. With a custom RBAC Role, administrators can do both.

**The role is not built-in, so is it safe to call it custom?** It is not. More values of `type` may be added, and for that reason a role that is not `built_in` should not be assumed to be `custom`. Anyone deciding whether administrators may edit a role should confirm that it is custom instead of inferring so by elimination.

**When did the role come into existence?** Use `created_at`, an RFC 3339 datetime string indicating when the RBAC Role was created.

**When did the role last change?** Use `updated_at`, which follows the same RFC 3339 format and indicates when the RBAC Role was last updated.

**Which value should be saved to refer to the role later?** Save `id`. Anthropic may change the `display_name` of a built-in role, which is its name for the access that the role grants.